The Verification Portal message **This invitation has expired** means an enrollment link ran out before an admin or owner of the end customer's Anthropic organization opened it and logged in. Along with the message, the portal tells the end customer to ask the platform for a new link. The platform gets one by creating another link for the same Claude Platform user profile.